**A removed MCP server's sign-in can stay behind**

On a Mac with a locked keychain, deleting an MCP server's saved sign-in may not be possible. That is one example of a case where removing a server from Claude Code leaves its stored sign-in undeleted. Starting with the January 5, 2027 release, Claude Code 2.1.359, users got a warning about this failure. The command that the warning belongs to is `claude mcp remove`.